A QA lead at a corporate training firm must approve a release of the firm's Mac app, which has moved to a newer build of its meeting library. Joining a call works, but she wants to know what else deserves testing before she signs off.

The app uses the Zoom Meeting SDK on macOS. The troubleshooting guide in the Zoom plugin for Claude covers this under version drift and recommends two steps. One is to re-run feature-level tests on four modules: breakout, share, annotation and AI companion. The other is to compare the API reference map for interfaces that were renamed or are newly required.

She schedules a test pass for each of those four modules. She also asks a developer to do the API reference map comparison and list any renamed or newly required interface that affects the app.